Kofi, a data analyst, mostly has Claude Code read scripts and edit files in his project folder. His region doesn't yet have server-side checks for auto mode, the permission mode where a classifier reviews actions before they run. He worries that from February 16, 2027, he'll have to confirm every single step.

He won't. In sessions without the server's checks, read-only actions still run without asking, and so do most file edits in the working directory, apart from protected paths. The approval prompts or denials apply to actions that auto mode would check, which include shell commands that change something. When Claude reads Kofi's scripts, work continues, but a shell command that deletes old output files is the kind of action he approves or Claude Code denies.